**Q: If I connect a third-party MCP server, it can read my entire chat and whatever my other servers are doing, right?**

By design it should not be able to. One principle of the Model Context Protocol (MCP) is that servers should neither read the whole conversation nor "see into" other servers. A server receives only the contextual information that is necessary, and the full conversation history stays with the host, the application process that runs the clients.

Each server also remains isolated. When something needs to cross from one server to another, the host controls that interaction, and the host process is the component that enforces the security boundaries between them.